**`McpServerStatus.source` (TypeScript Agent SDK)**

`source` on `McpServerStatus` tells a TypeScript Agent SDK application where an MCP server's definition came from, and it requires Agent SDK v0.3.274 or later. Its values match those of `source` on `McpServerProvenance`: `sdk`, `plugin`, or a configuration scope. Use it instead of `name` to decide how far to trust a server, since only the application's own in-process server reports `sdk`, whatever other servers are called. Give a server with an unrecognized `source` the same treatment as any server whose `source` isn't `sdk`.

```typescript
const isOwn = (s: McpServerStatus) => s.source === "sdk";
```